To stop an agent from operating on outdated and current guidance at once, its instructions need to change at the same moment the underlying procedure does. Information also flows the other way: every decision subject matter experts make while the agent is being built gets written back into the standard operating procedure (SOP), sharpening it for human staff and for the agent alike. Anthropic's forward deployed engineers call this keeping the agent and the SOP in step, one of two key owner responsibilities in their playbook.